**In a tool loop, does Claude always think at the start and then just execute?**

*My agent's parser expects a thinking block on the first response and none after tool results. It broke today.*

The parser's assumption is the problem. Adaptive thinking on the Claude API starts over with every request, so Claude decides afresh each time whether to reason. In a tool loop, where your app runs the tools Claude calls and sends back the results, Claude can think before the first call, after any tool result, or never during the loop. No position in the sequence reliably has a thinking block, and no position reliably lacks one. Write the application code to accept both shapes of response, those with thinking blocks and those without, at every step.